An agent that has been busy may stop at a tool call that needs your decision. In the web console of a self-hosted Claude Managed Agents server, where the session's page updates during the work, look at that call's card: it offers **Approve** and **Deny**. The session's badge gives a second clue, since it reads **Idle** while the call is waiting on you.